**Finding and ending the blocking transaction**

When a transaction blocks the migration during a Kubernetes upgrade of self-hosted Claude Managed Agents and you can't wait for it, you need its `pid`. The log line about the lock may include one. Otherwise, locate the waiting migration's row in `pg_stat_activity` and apply `pg_blocking_pids(pid)` to it. Pass the result to `SELECT pg_terminate_backend(<pid>);`, which drops the blocker's uncommitted work. Rerun `helm upgrade` only once the migration Job has either finished or failed.